A game studio keeps its staff in identity provider groups such as artists, engineers and producers, and it syncs them to Claude Enterprise with SCIM provisioning. Anouk, the studio's sysadmin, wants each of those teams to have seats once Anthropic replaces Standard and Premium seats with the usage-based Claude Enterprise seat.

The place to look is the Enable group mapping table. She finds it at Organization settings → Organization and access → User provisioning → SCIM directory sync. Every group that needs seats under the new consumption model must be listed in that table, so Anouk should compare it with her list of teams and make sure none is absent. After the flip, with group mappings enabled, she should also confirm that the group assignments reference the new Claude Enterprise seat type.